**Q: I want to join the Claude Enterprise usage report to our other data. What do the IDs look like, and is `claude_tag_user_id` the person's claude.ai ID?**

It is not. `claude_tag_user_id` is the Slack user ID of the member to whom Claude Tag (Claude in Slack) usage is attributed. Identifiers from the Claude API's `GET /v1/organizations/analytics/usage_report` look like these examples:

- `organization_id`: `org_013FP9SaFPBg7Kw7fetjn6cF`
- `rbac_group_id` (a team): `rbac_group_012rppKaSVsmTo6NqRDXQXNF`
- `slack_channel_id`: `C0123ABCDEF`
- `claude_tag_user_id`: `U0123ABCDEF`

The last three are populated only when their dimension is in `group_by[]`, and `claude_tag_user_id` cannot be combined with `group_by[]=rbac_group_id`. The report is legacy, requires a Claude Enterprise plan and a `read:analytics` key, and gives way to `GET /v1/organizations/analytics/usage` for new integrations.